**What toolchain is needed to write a Claude Code mod?**

None of the usual JavaScript tooling is required. You can skip installing Node.js, configuring a bundler and compiling anything before you use the code. The reason is that Claude Code itself loads JavaScript (`.js`) and TypeScript (`.ts`) files directly. That applies to the hooks module, the entry file of a mod, where a mod is a Claude Code plugin that handles events with your functions. Your Claude Code should be v2.1.287 or later.